**I'm new to hiring and my manager keeps asking for "the numbers." What does Anthropic's HR plugin suggest I measure?**

The plugin's `recruiting-pipeline` skill, published in Anthropic's anthropics/knowledge-work-plugins repository on GitHub, lists five recruiting metrics to track. They are pipeline velocity, conversion rates, source effectiveness, offer acceptance rate and time to fill. Two of them are counted in days: pipeline velocity per stage, and time to fill from the opening of the requisition to the accepted offer. Conversion rates capture drop-off between stages, source effectiveness shows which channels produce hires, and offer acceptance rate compares offers extended with offers accepted.